The check-in layout of Anthropic's single-agent-loop skill (anthropics/single-agent-loop-kit) has a heading and three sections:

```text
## Check-in: <which stop, for example "after the baseline">

**Found**

**Recommend**

**Need from you**
```

It ends on one question with its answers spelled out, answerable in a word or two. The length is about fifteen lines with at most one small table, or about twenty-five lines after a change. Detail lives in `single-loop/PLAN.md`, which also holds owner-only questions under "Open questions for owners". Questions that step 1 (baseline) asks in order to build an eval are stops too, but they do not use this layout.